**My spreadsheet hardcodes cache reads at 10% of input for every Claude model. Still right?**

Only for some models. A cache read is the charge for prompt tokens served from the prompt cache, and its share of the base input price varies:

- **2.5%:** Claude Fable 5.2, Claude Mythos 5.2, Claude Fable 5.1, Claude Mythos 5.1
- **5%:** Claude Opus 5.6, Claude Opus 5.5, Claude Sonnet 5.6, Claude Sonnet 5.5
- **10%:** other models, Claude Haiku 5.5 among them

Give each model its own rate. On Claude Haiku 5.5, 10% of the $0.10 per million tokens (MTok) input price yields $0.01 / MTok for prompts up to 100,000 tokens. On Claude Sonnet 5.6, 5% of $2 works out to $0.10 / MTok, half of what your flat 10% would predict.